**Q: Cowork vs. Claude in Microsoft 365: same thing in a different window?**

They are two different tools, each suited to a different moment in the work. Claude in Cowork builds finished deliverables by drawing across many sources. Claude inside Microsoft 365, the add-in for Word, Excel, PowerPoint and Outlook, starts from a file you are already working on: it refines that file, debugs it and shapes it. The add-in also carries context from that file into other documents you are building. Assembling a report from scattered material is Cowork's moment, while fixing a formula in the workbook you have open belongs to the Microsoft 365 add-in.